Google Tag Manager by Markifact is a plugin for Claude, made by Markifact and listed in the plugin marketplace on claude.com. Its purpose is to let a user audit, build and publish Google Tag Manager from within Claude. The marketplace listing opens with the line "Audit, build and publish Google Tag Manager in Claude" and places the plugin in two categories, Marketing and APIs.